**Q: Do I have to keep checking a web page to find out when a new Claude Desktop version ships?**

No. The Claude Desktop changelog has an RSS feed, and subscribing to it tells you about each release when it comes out.

The feed helps most when your devices are on `staggered`, the slower release channel. Anthropic aims to move `staggered` every Thursday, usually to the release that the changelog dates to the Thursday before, so following new releases gives you about a week to tell your users. Anthropic may choose another day or another release, for example because of a critical security fix, so the weekly pattern is only a guide.